# `ClaudeSDKClient`: one session, many exchanges

In the Python Agent SDK, `ClaudeSDKClient` is the class that keeps a conversation session with Claude Code alive across several exchanges. It corresponds to what the TypeScript SDK's `query()` function does internally, which is to create a client object able to continue a conversation. The constructor is `ClaudeSDKClient(options: ClaudeAgentOptions | None = None, transport: Transport | None = None)`, so both the configuration and the custom transport are optional. Every other method on the class is async.

Three methods frame the life of a client. `connect(prompt)` opens the connection and can carry an initial prompt or a message stream. `query(prompt, session_id="default")` submits a new request in streaming mode, taking either a string or an async iterable of dicts. `disconnect()` ends the connection. Using the client as an async context manager handles connection management automatically:

```python
import asyncio
from claude_agent_sdk import ClaudeSDKClient


async def main():
    async with ClaudeSDKClient() as client:
        await client.query("What's the capital of France?")
        async for message in client.receive_response():
            print(message)

        await client.query("What's the population of that city?")
        async for message in client.receive_response():
            print(message)


asyncio.run(main())
```

The second question can say "that city" because the session retains the earlier context.

Messages come back through one of two async iterators. `receive_response()` yields messages until it has delivered a `ResultMessage`, that message included, which suits the ask-then-read pattern above. `receive_messages()` yields all messages from Claude. With either iterator, avoid leaving the loop with `break`, since doing so can cause asyncio cleanup issues. Let the iteration finish, or set a flag once you have what you need.

The client can also cut work short. `interrupt()` sends an interrupt signal, and it works only in streaming mode. The standalone Python `query()` function does not support interrupts.